# Glossary: five terms for sending events to a Claude Managed Agents session

A Managed Agents session streams events to the client, and the client sends user messages and tool results in. These entries cover what the client may send and when.

**Queued message.** An event sent while the session is `running` or `idle`. The client does not need to wait for a reply first: three `user.message` events sent one after another are processed in the order they were sent. Queuing does not apply in the two states defined next, which accept only settle events, meaning events that resolve what is pending rather than start new work.

**`requires_action`.** A `stop_reason` indicating that the session is waiting on the client. A `user.message` sent in this state is rejected with a 400, unless the session has async tools.

**`budget_reached`.** The state of a session paused at its budget. The session takes only settle events while paused. It resumes when the developer changes the budget or removes it.

**`user.tool_confirmation`.** The client event that resolves a tool call whose `evaluated_permission` is `ask`. An application that shows a person an approval prompt sends this event once the person decides.

**`user.custom_tool_result`.** The client event that resolves a call to a custom tool. Such a call appears in the event stream as `agent.custom_tool_use`.

The last two entries are easy to confuse because both unblock a waiting session. The pending call determines which one to send: a call marked `ask` needs the confirmation, and a custom tool's call needs the result.